Holding a key does not exempt a principal from IAM checks on Claude Platform on AWS. The permissions required for SigV4-signed calls apply equally to key-based calls, and both STS actions, `sts:GetWebIdentityToken` and `sts:TagGetWebIdentityToken`, are among them. An administrator deciding which principals may use API key authentication grants one further IAM action to those principals, and its name is `aws-external-anthropic:CallWithBearerToken`.